# Troubleshooting rejected requests in the beta Messages API

Several fields of the beta Messages API (`POST /v1/messages`) carry rules that cause a rejection when broken. Match the symptom to its cause.

**A resent assistant turn fails after a fallback.** The `fallback` block marks the boundary between content from before and after a fallback hop, and the server validates the turn against it. Where thinking runs flank that boundary, dropping the block fuses them into a span the server cannot validate. Shifting the block into the middle of one thinking run fails too. Restore it to its original position. Between non-thinking blocks, placement does not affect thinking validation, so look elsewhere in that case.

**A `role: "system"` message is refused.** Check whether it has neither content nor any `output_config` fields, which is not allowed. An empty `output_config` of `{}` is fine only alongside content. The per-message `output_config` holds per-turn fields such as `effort`, while `format` stays top-level only.

**A customer-billed request is refused.** The policy `{"type": "billing_policy", "bill_to": "user_profile"}` charges the customer behind the profile in the `anthropic-user-profile-id` header. The request is rejected, and not billed to you, if that customer has no Anthropic organization linked to the profile or has not allowed your organization to bill it.

**One request in a Message Batch shows `errored` with `invalid_request_error`.** Look for `"bill_to": "user_profile"`, which Message Batches does not currently support. No one was billed for that request, and the rest of the batch runs as usual. In batches, omit `billing_policy` or send `"bill_to": "self"`.